**Worked example: counting the Within plugin's 21 tools**

Suppose an operations lead opens the Claude marketplace listing for the Within plugin and wants to know how much of its toolset concerns processes. The question fits the plugin, because the Within MCP connects to a user's Within workspace so that the user can query the organization's processes and explore the process index knowledge graph, which links processes to systems and teams.

**Step 1: collect the process tools.** There are nine:

1. `search_processes`
2. `get_process_details`
3. `query_process_details`
4. `get_process_hierarchy`
5. `query_process_hierarchy`
6. `get_hierarchy_node_details`
7. `get_process_observations`
8. `get_observation_citation`
9. `get_recent_process_changes`

**Step 2: set aside the artifact tools.** Four tools have "artifact" in their names.

**Step 3: list what remains.** Eight tools belong to neither group: `search`, `fetch`, `list_accessible_workspaces`, `list_sessions`, `list_users`, `get_capture_stats`, `get_agent_builder_instructions` and `get_agent_builder_resource`.

**Step 4: check the total.** Nine process tools, four artifact tools and eight others add up to 21, which matches the number of tools that Within lists.

The count shows that process tools form the largest of the three groups, at nine of 21. Two of them, `get_hierarchy_node_details` and `get_observation_citation`, lack the word "process" in their names, so a tally that relied on that word alone would find only seven.